**Q: The Zoom plugin's meeting events guide has a "Programmatic Setup" option, so I assume it shows an API call that creates my webhook subscriptions?**

It doesn't. Under that heading, the "Meeting Details with Event Subscription" guide in the partner-built Zoom plugin (`anthropics/knowledge-work-plugins`) says event subscriptions are configured at app creation time in the Marketplace portal. What it does through the API is verify subscription status. A request to `https://api.zoom.us/v2/webhooks` with a bearer token lists the app's webhook subscriptions:

```javascript
const response = await fetch(
  'https://api.zoom.us/v2/webhooks',
  {
    headers: { 'Authorization': `Bearer ${accessToken}` }
  }
);

const webhooks = await response.json();
console.log('Active webhooks:', webhooks);
```